Seeing how one's choices affect metabolic health is the purpose that Levels gives for its service in its Claude marketplace listing. To support that, a person's continuous glucose monitor, their food logs and their lab results are connected with one another. Levels is the service that joins those three sources, and it also has a connector for Claude that brings the data into a chat.